Routing a Zoom Contact Center problem starts with five questions. Which surface is involved: the Contact Center app in the Zoom client, a web SDK/campaign embed, Smart Embed or a REST API workflow? Is the runtime web, Android or iOS, on what exact SDK version? What app type, scopes, token owner and Contact Center admin role apply? Which queue/flow/engagement IDs are targeted, over `voice`, `video`, `chat` or callback? What exact endpoint or event, full response code and message, and single representative payload prove the failure? The Zoom plugin for Claude lists these to ask first in "Forum-Derived Top Questions (Contact Center)".